Instructions for setup, deployment, webhook registration and testing in the Claude Managed Agents self-hosted sandboxes examples are now kept per provider. Each provider in the claude-quickstarts version has a README that works as a standalone runbook for those steps. A developer searching for the earlier guides from the claude-cookbooks version will not find them, because the move dropped both `docs/usage-guide.md` and `docs/upgrade-guide.md`.